The `input_tokens` field in the Claude API represents only the tokens that appear after the last cache breakpoint of a request, not the whole input. Total input is the sum of three fields, adding tokens read from cache and tokens written to cache:

```text
total_input_tokens = cache_read_input_tokens + cache_creation_input_tokens + input_tokens
```

For a 200k-token cached document and a 50-token user question, the field shows `input_tokens: 50` while the total input is 200,050 tokens.